Operators at a water treatment plant consult an assistant built on `claude-opus-5-5`. Its developer has a first-choice and a second-choice backup for declined questions, and wonders whether the API races them or picks one at random.

With server-side fallback, a beta of the Claude Messages API, it does neither: the `fallbacks` list is run in order until one model answers.

```python
client = anthropic.Anthropic()

response = client.beta.messages.create(
    model="claude-opus-5-5",
    max_tokens=1024,
    fallbacks=[
        {"model": "claude-opus-5"},
        {"model": "claude-opus-4-8"},
    ],
    messages=[{"role": "user", "content": "What causes chlorine residual to drop?"}],
    betas=["server-side-fallback-2026-07-01"],
)
```

In this Python SDK call, a refusal from `claude-opus-5-5` sends the request to `claude-opus-5` first. If that model answers, `claude-opus-4-8` never runs. The preferred backup therefore goes at the top. An entry can also override settings for its own attempt, `max_tokens` for example. The list takes up to three models, each a permitted fallback of the requested model.